A newly hired head of product at an outsourcing firm has to decide what to modernize first in a business built on phone agents. He looks for a peer who faced the same choice and stated clear priorities.

Bruce Sharpe, Chief Product Officer at Humach, is one such peer. The Claude customer case study on Humach says the company, a customer experience (CX) solutions provider for over 35 years, wanted to modernize and future-proof its business. Sharpe recognized the need for two changes to Humach's CX operations: introducing real-time insights into customer interactions, and enhancing the company's digital agent layer. The goal behind both was to manage repetitive requests and empower customer self-service. Humach pursued this by partnering with Innovative Solutions and building on Claude in Amazon Bedrock.